The Connector options step of the `onboarding` skill in the Claude for Manufacturing plugin produces one table, with one row per named system. Its columns are System, What exists, Route and Next step. Route takes one of three values: `custom-connector`, export (already running), or planned, which means the plant has said it is moving systems. A sample row from the skill:

| System | What exists | Route | Next step |
|---|---|---|---|
| SolidWorks | No vendor MCP found | Export (already running) | Nothing needed; revisit if a vendor MCP appears |